**Getting Google Cloud ready for a GitLab pipeline that runs Claude Code**

A team that wants its GitLab pipeline to run Claude Code on Google Cloud without storing service account keys prepares the cloud side first. It creates a service account holding Agent Platform permissions, turns on Google Cloud's Agent Platform API in the GCP project, and makes Google Cloud accept GitLab's OpenID Connect (OIDC) job tokens. That last piece is Workload Identity Federation configured to trust GitLab OIDC. Together these are the prerequisites for the Agent Platform job in Claude Code for GitLab CI/CD, which is currently in beta.